Writing to Slack needs explicit approval, so a business pulse is posted there only when Slack is connected and the user has confirmed. Saving is offered at the same point, once the pulse has been shown, and puts a copy in the owner's drive using the Files connector where it is available. Neither offer is repeated if the owner declines or gives no answer. The skill that lays down this one-time offer is business-pulse, from the small-business plugin in Anthropic's anthropics/knowledge-work-plugins repository.